Jotform Sign, the e-signature plugin in the Claude marketplace, also covers what happens after a document has been sent for signing. It lets users track a document's status and manage signed documents in one place. The listing gives this as one of the plugin's key features, next to generating documents and sending them for signature.